Claude Enterprise (claude.ai) organizations get the members, invites, and usage and cost analytics endpoints, together with a group of Enterprise endpoints: groups and group members (read and write), custom roles (read), spend limits, and the Claude Enterprise Analytics API. One kind of credential covers them all, a scoped key created in claude.ai by the organization's primary owner, rather than an `sk-ant-admin` key. Current SDK releases place the methods under `client.beta.organization`. An early-access preview also lets some Console organizations manage spend limits with their admin credential.